**Max page size on the Compliance API Activity Feed? And can I decode the cursor to work out where I am?**

The `limit` parameter tops out at 5,000 per page, under both window polling and cursor-driven reads. As for decoding, don't: cursor values are opaque strings, and clients must not parse them. A cursor is the value you take from one response and hand back on a later request, for example a response's `last_id` sent as `after_id`. Store it and return it exactly as received. To learn whether more pages may remain, read the response's `has_more` field.